Claude profiles and Claude usernames are in beta on Ultra plans. A username is a unique public @name on Claude, and a profile is the page where its owner can share artifacts they've made. Making a profile public has its own conditions: it requires a Pro, Max, or Ultra plan, and it isn't available in all regions. Claude Mobile doesn't include profiles.